Before a meeting, a plant controller is handed a list of possible bidders with a note saying how many are approved. She wants to see each supplier's standing at a glance and trace where the counts came from.

Step 8 of the `supplier-quote-request` skill in Claude for Manufacturing lays out candidates in five columns: Supplier, ID, Approval status, Basis and Requalification. One example row:

| Supplier | ID | Approval status | Basis | Requalification |
|---|---|---|---|---|
| Example Plating | VEND-5133 | **not confirmed approved** | NetSuite vendor, category finishing; not on the approved table | first article and a process audit before production |

The numbers are traceable too. Every count on the list, whether approved suppliers, not confirmed approved suppliers or single-source commodities, goes in the figures block along with the table and filter it came from.